On her MacBook, Hana chose an ECDSA P-384 key for her domain because that path works with LibreSSL, the `openssl` binary macOS ships by default. Her TXT record with `k=ecdsap384` has propagated on the domain apex. The only login example she has, from a colleague, was written for an Ed25519 key.

DNS login to the official MCP Registry (in preview) looks slightly different for her key type. The private key in `key.pem` is read with `openssl ec`, and the `mcp-publisher` command includes `--algorithm ecdsap384`:

```bash
MY_DOMAIN="example.com"

PRIVATE_KEY="$(openssl ec -in key.pem -noout -text | grep -A4 "priv:" | tail -n +2 | tr -d ' :\n')"
mcp-publisher login dns --algorithm ecdsap384 --domain "${MY_DOMAIN}" --private-key "${PRIVATE_KEY}"
```

Her colleague's Ed25519 command carries no `--algorithm` flag, and it extracts the key with `openssl pkey` and `grep -A3` where hers uses `openssl ec` and `grep -A4`.